# Briefing: Zoom rate limit constraints for an integration team

This briefing summarizes design constraints from "Rate Limiting Strategy", a concept page in the `rest-api` skill of the partner-built Zoom plugin in Anthropic's knowledge-work-plugins GitHub repository. The page covers Zoom's limits by plan and category, along with production strategies for handling them.

**Capacity is pooled.** According to the guide, limits apply per account. Every user and every app on the account shares them, so a new integration uses the same allowance as the apps already installed there.

**Video SDK plans determine the tier.** An account on Annual Prepay Monthly Usage, or on the deprecated Pay As You Go plan, is held to Pro limits. Any other Video SDK plan receives Business+ limits, the tier that also covers Business, Education, Enterprise and Partners accounts.

**Zoom Phone has its own table.** On Pro, the Phone API permits Light calls at 20/sec, Medium at 10/sec, Heavy at 5/sec and Resource-Intensive at 5/min. On Business+, the figures are 40/sec, 20/sec, 10/sec and 10/min. Heavy and Resource-Intensive Phone calls share one daily limit: 15,000 on Pro and 30,000 on Business+.

**Bulk scheduling needs several hosts.** Meeting and webinar creates and updates are limited to 100/day per user, counted across all Meeting/Webinar IDs that user hosts. The guide recommends spreading bulk creation over multiple host users.

**User management cannot always run in parallel.** Zoom's lock-key rule allows only one operation at a time on certain resources. A second simultaneous DELETE on the same userId is not permitted, and GET/PATCH/PUT/DELETE requests are blocked while a POST to `/v2/users` is in progress. The guide's sample error has code 429 and the message "Too many concurrent requests. A request to disassociate this user has already been made."